**Who decides when our sandbox migration ticket can be closed? I'm the reviewer for a self-hosted Claude Managed Agents cluster on GKE, and I need pass/fail criteria.**

For the move of sandboxes to the Agent Sandbox `v1beta1` API, three results must all pass:

1. A newly created session can run a command.
2. An older session can run a command too.
3. Neither of the migration's two version checks shows `v1alpha1`.

One failure means that the migration isn't finished. If the cluster has a maintenance exclusion, leave it in place until all three pass, and remove it only then. When a session fails its test, the log of the dispatcher, which gives each session its sandbox pod, is the place to look:

```bash
kubectl -n cma logs deployment/cma-dispatcher
```